Hand-grading a sample is the check to run before trusting an LLM judge, the second model that grades answers in an eval, with free text. Grade a handful of saved answers yourself and compare your grades with the judge's verdicts, its decisions on each answer. A judge should agree closely with human experts. Where you and the judge disagree, make the rubric (the written rules for correct and incorrect) clearer and run it again. Claude Academy lists this as the last of six steps in building a small eval.